**Q: Could a role from the EFS setup call AWS KMS directly and decrypt things with our key? Auditing the S3 template now.**

No. In the Amazon S3 setup for Enterprise Frontier Safeguards (EFS, in beta) customer-owned storage, two limits apply. First, every KMS permission that a role has is scoped to the KMS key that the setup file creates for your bucket, so those permissions don't extend to other keys. Second, `kms:GenerateDataKey` and `kms:Decrypt` carry the `kms:ViaService` condition for Amazon S3 in your bucket's region. A role can therefore encrypt and decrypt with that key only through Amazon S3, and not by calling AWS KMS itself. You can confirm both limits in the role policies of the CloudFormation template or Terraform file.